**Creating, reading and updating telemetry destinations with the Anthropic Rust SDK**

*First week on Claude Platform. I was asked to set up a telemetry destination for our organization from a Rust service and adjust it later. Where do I begin?*

Start at `client.organization().telemetry_destinations()` in the Anthropic Rust SDK. Three of its methods cover this work, and awaiting any of them returns a `TelemetryDestination`:

- Make a new one with `create(TelemetryDestinationCreateParams)`, which sends `POST /v1/organizations/telemetry_destinations`.
- Fetch one with `retrieve(TelemetryDestinationRetrieveParams)`, which sends `GET /v1/organizations/telemetry_destinations/{destination_id}`.
- Change one with `update(TelemetryDestinationUpdateParams)`, which sends `POST /v1/organizations/telemetry_destinations/{destination_id}`.

The update uses `POST`, as create does. The `{destination_id}` path segment appears in `retrieve` and `update` but not in `create`.